Suppose someone attests to the automatic control `sso_enabled` on the claude.ai Security posture page, and the setting's current value later changes. That statement no longer holds, because a changed value ends an attestation on automatic and information-only controls. For some automatic controls, an accepted risk also lapses once the check passes. Apart from these triggers, an attestation lasts until a person clears it, a person changes it, or the calendar reaches its end date. The field name for that end date is `review_date`.